A technical trainer named Devon is updating an onboarding handout for new hires. His old step says to start a fresh chat with a command whose name no longer turns up in the editor, and his screenshots use words that the panel has dropped.

The explanation is a wording change in Claude Code 2.1.334. In that release, the Claude Code panel in VS Code began saying "session" where it used to say "conversation" or "chat". The change covers menus, dialogs and notices. The command once called "New Conversation" was renamed "New Session".

To fix the handout, Devon replaces "New Conversation" with "New Session" in the step. He also rewrites his descriptions of the panel's menus, dialogs and notices to say "session", so that trainees on 2.1.334 read the same word that they see on screen.